# Troubleshooting: a 400 error that asks for `allowed_callers` on Claude web search

**Symptom.** A Claude Messages API request that includes `web_search_20260209` or `web_search_20260318` fails with a 400 error telling you to set `allowed_callers: ["direct"]`.

**Cause.** These versions of the web search tool use dynamic filtering by default. Dynamic filtering invokes the search from inside code execution, so that Claude's code can filter results before they enter the context window. To make that happen, the tool's `allowed_callers` field defaults to `["code_execution_20260120"]` on `web_search_20260209` and later. A model that does not support programmatic tool calling, meaning calling tools from code, requires the direct setting, and the API rejects the request when it is missing.

**Fix.** Tell the API that Claude should call web search directly:

```json
{
  "type": "web_search_20260209",
  "name": "web_search",
  "allowed_callers": ["direct"]
}
```

This setting turns dynamic filtering off. If filtering is what you want, use a model that has it: Claude 4.6 and later models, or Claude Mythos Preview.

**What is not required.** The code execution tool does not need to appear in `tools` for dynamic filtering. The API provisions code execution automatically whenever filtering runs.

**A related check.** Before sending a request, you can confirm that a model accepts web search at all by reading `capabilities.server_tools.web_search.supported` for that model from the Models API. That value tells you whether the model accepts the web search tool. The `allowed_callers` requirement described above is a separate condition that depends on programmatic tool calling.